**Which blocks accept `transformations`**

`transformations`, the optional field that can turn Claude's image resizing into an error, belongs to image blocks in a Messages request. An image block nested inside a document's content accepts it like any other image block. The `document` block itself does not accept it. PDF pages are rasterized, meaning converted to images, on the server at dimensions you don't control.

```json
{
  "type": "image",
  "source": { "type": "base64", "media_type": "image/png", "data": "..." },
  "transformations": { "oversized_image": "error" }
}
```